**Do I have to pick a particular Claude model to get responses that follow a JSON schema? We call Claude through Microsoft Foundry.**

No special model is needed. The feature is called structured outputs, and every Claude model supports it through the Messages API. Microsoft Foundry is one of the platforms where it is available.

The others are the Claude API, Claude Platform on AWS, Amazon Bedrock, Amazon Bedrock (bedrock-runtime), Claude Models on Google Cloud (Anthropic managed), and Claude Models on Google Cloud (Google managed).

The exception is Managed Agents, where structured outputs are not available. If you use Claude 5.5 or an earlier model, Anthropic has a separate guide, "Structured outputs on Claude 5.5 and earlier".